**Q: We've shipped agents on a few frameworks and are now evaluating Microsoft Agent Framework and Strands Agents. Where is their MCP extension support flagged as incomplete?**

The community-maintained Model Context Protocol (MCP) Extension Support Matrix gives Microsoft Agent Framework two partial entries. One is Skills over MCP (`io.modelcontextprotocol/skills`), for discovering skills and reading their instructions and supporting files. The other is Tasks (`io.modelcontextprotocol/tasks`), for asynchronous execution of long-running operations.

Strands Agents has a partial entry for OAuth Client Credentials (`io.modelcontextprotocol/oauth-client-credentials`), which provides machine-to-machine auth without interactive user login. Support for that auth extension is tracked separately from the core MCP authorization features, so check its specification and the `ext-auth` repository for the latest implementation status. All three extensions are opt-in and require a declaration from both client and server.